A busy deputy general counsel has an hour to check a memo with dozens of citations. If every one carries the same warning, she has no way to decide where to spend that hour.

The reg-gap-analysis skill, found in the privacy-legal plugin of Anthropic's claude-for-legal repository, tags every citation in the gap analysis with its source. Citations that come from model knowledge, rather than from a research tool, the web or the user, do not share one blanket "verify" tag. They get one of three tiers: `[settled]` for stable, well-known references, `[verify]` for items such as thresholds and effective dates, and `[verify-pinpoint]` for pinpoint citations such as subsection letters.

The skill's reasoning is that tiering surfaces the real verification work, since "a reader who verifies everything verifies nothing." It also instructs that the tags never be stripped or collapsed.